Factory's Code Droid, an AI system that turns project management tickets into pull requests, is powered in part by Claude. In a technical report from Factory, which Anthropic cited in its case study on the company, the Code Droid delivered state-of-the-art performance on software engineering benchmarks. The result was Factory's own finding, as of that report.